**Four possible results for each worker-classification test**

Employee-leaning, IC-leaning (independent contractor), Fails prong X, and Uncertain due to a contested prong are the results that a single test can produce in the write-up. Before reaching one, the write-up records the test's name, what it governs (federal tax, state wage-hour or unemployment insurance, for example), a pinpoint citation, and the date its currency was verified. A table pairs each factor or prong with the intake facts and a signal or pass/fail. Research, not memory, must establish whether the test balances many factors, requires every prong to be satisfied, or is a hybrid. This format comes from the worker-classification skill in Anthropic's claude-for-legal repository.